Counting tool requests is enough to detect parallel tool calls in a Claude API response from the Python SDK. Keep only the blocks whose `type` is `"tool_use"` and check whether `len(tool_uses) > 1`. To answer each one, branch on `tool_use.name`, take the arguments from `tool_use.input`, and copy `tool_use.id` into the result.

```python
tool_uses = [block for block in response.content if block.type == "tool_use"]
tool_results = []
for tool_use in tool_uses:
    if tool_use.name == "get_time" and "Los_Angeles" in str(tool_use.input):
        result = "2:30 PM PST"
    else:
        result = "..."  # output for the other calls
    tool_results.append(
        {"type": "tool_result", "tool_use_id": tool_use.id, "content": result}
    )
```